**Q: Can I send `"served_version_id": "latest"` to Update Plugin so it serves the newest version?**

No, `latest` is not accepted there. The Update Plugin endpoint of the Plugins API (Claude Enterprise organizations only) needs an explicit version ID. It takes two identifiers: the path parameter `plugin_id`, which is prefixed `plugin_`, and the body parameter `served_version_id`, a string prefixed `pluginver_` that names the version to serve and pin. A request to `POST /v1/organizations/plugins/{plugin_id}` therefore carries a body like this:

```json
{
  "served_version_id": "pluginver_01KaZmQpRsTuVwXyZ2b4c6d8"
}
```

The served version is pinned to whichever ID you name, and that pinning cannot currently be undone through the API or in claude.ai.